Reading a trust policy for a Claude-based ferry-timetable assistant, a reviewer raises a gap: if a whole family of Anthropic roles may sign in, any of them could claim to be the deleting one. He drafts an extra rule to close it.

That rule already exists in the Enterprise Frontier Safeguards (EFS) CloudFormation template for a customer-held Amazon S3 bucket. The transcripts role and the review role each carry a Deny named `OnlyNamedRolesMayRemove`, which refuses `sts:AssumeRole` with the removal source identity unless the caller is a listed role. The transcripts version reads:

```yaml
- Sid: OnlyNamedRolesMayRemove
  Effect: Deny
  Principal: {"AWS": "*"}
  Action: sts:AssumeRole
  Condition:
    ArnNotEquals:
      aws:PrincipalArn: ["arn:aws:iam::804820989669:role/anthropic-storage-broker-transcripts"]
    StringEquals:
      sts:SourceIdentity: anthropic-efs-transcripts-removal
```

On the review role, the guarded identity is `anthropic-efs-review-removal`, and two callers are exempt: `anthropic-review-broker-cases` and `anthropic-review-broker-aws`.